**Cache hit rate on our multi-turn chats dropped after a deploy. Can the Claude API itself point to what broke the prefix?**

It can, through cache diagnostics, which launched in beta on May 13, 2026. Include the `cache-diagnosis-2026-04-07` beta header and pass `diagnostics.previous_message_id` on the Messages request:

```json
{
  "diagnostics": {
    "previous_message_id": "..."
  }
}
```

With that in place, the API reported a `cache_miss_reason`, which explained where the prompt cache prefix diverged from the previous turn. Both pieces belong in the request: the beta header and the `previous_message_id` field. Run it on a conversation from the new deploy and use the reported divergence point to find what changed.